**`memory_store_id` on List Sessions**

`memory_store_id` is an optional string query parameter on the Claude API's `GET /v1/sessions` (List Sessions, Managed Agents beta). It matches on a session's resources: a session is returned when its resources contain a `memory_store` with the given memory store ID. The `MEMORY_STORE_ID` shell variable in this command holds that ID.

```bash
curl "https://api.anthropic.com/v1/sessions?memory_store_id=$MEMORY_STORE_ID" \
    -H 'anthropic-version: 2026-10-21' \
    -H 'anthropic-beta: managed-agents-2026-04-01' \
    -H "Authorization: Bearer $ANTHROPIC_API_KEY"
```